Past 100 lines, a skill's reference file needs a table of contents at the top, which lets Claude see everything the file covers during a preview. Depth is limited too. Each reference file should be reachable through a direct link from SKILL.md, which keeps references one level deep instead of deeply nested. Both points are listed as important guidelines in skill-creator, the guide for authoring Claude skills that is included in the financial-analysis plugin of the anthropics/financial-services repository.